**Avoiding a second cache bill after a refusal**

A request has read a long conversation from the cache, the model refuses, and the developer wants to try a different model. Caching that conversation again would mean paying for it twice. Claude Platform addresses this with fallback credit, currently in beta and turned on with the header `fallback-credit-2026-07-01`. Only the part that the first model read from its cache is credited. Supported models are `claude-fable-5-2`, `claude-mythos-5-2`, `claude-fable-5-1`, `claude-mythos-5-1`, `claude-fable-5`, `claude-opus-5-6`, `claude-opus-5-5`, `claude-opus-5`, `claude-sonnet-5-6` and `claude-sonnet-5-5`.